A Claude Code mod hook that reads something like the `file_path` of a Read call narrows the input itself, since tool inputs are untyped in the declarations that mods are written against. The reason is that those declarations contain no tool table. They are generated, and they match the engine's embedded declarations byte for byte. The file holding them is `types/claude-code.d.ts` in the mods folder of anthropics/claude-code.